The pia-generation skill in Anthropic's claude-for-legal privacy-legal plugin notes that a team's house trigger for a Privacy Impact Assessment (PIA) may not match regulatory DPIA triggers, the mandatory-assessment rules of regimes such as GDPR and UK GDPR. Some teams run a PIA for everything, while others do so only for high-risk processing. On format, the skill is direct: when the plugin's config CLAUDE.md holds the structure of the seed PIA, the team's own reference assessment, Claude is told to use it, so the result resembles the team's other PIAs instead of a generic one.